**Only getting 20 workspaces back. Max page size?**

The maximum is 1000. Twenty is simply what the Claude API's List Workspaces endpoint (`GET /v1/organizations/workspaces`, beta organization API) returns per page when you don't specify a size. The `limit` query parameter sets the number of items on a page, and it accepts values from `1` to `1000`.

```bash
curl "https://api.anthropic.com/v1/organizations/workspaces?limit=1000" \
    -H 'anthropic-version: 2026-10-21' \
    -H "Authorization: Bearer $ANTHROPIC_API_KEY"
```

If `has_more` in the response is `true`, further results remain, and you can fetch the next page by passing the response's `last_id` as `after_id`.